Dr. Okafor runs a small ecology lab and has already built two Claude Managed Agents agents, one for literature searches and one for data cleanup. She wants a lead agent to be able to call on both. How does she list them in the Anthropic Terraform provider?

In the `anthropic_beta_agent` resource, `multiagent.multiagent_20261001.subagents.enabled.predefined_agents` lists the predefined agents that an agent can spawn as session threads:

```terraform
multiagent = {
  multiagent_20261001 = {
    subagents = {
      enabled = {
        predefined_agents = [
          { agent = { id = anthropic_beta_agent.search.id } },
          { agent = { id = anthropic_beta_agent.cleanup.id } },
        ]
      }
    }
  }
}
```

The list holds at most 20 entries, so her two fit. Its default is null. Null and an empty list mean the same thing: no predefined agents. The lead agent therefore has none until she adds entries.